**Q: A colleague told me there's a sample repo in Zoom's GitHub showing a chatbot hooked up to Claude. Is that true?**

Your colleague is right. The `build-zoom-team-chat-app` skill, part of the partner-built Zoom plugin in Anthropic's knowledge-work-plugins repository, points to sample code in Zoom's GitHub organization. One entry is the Claude Chatbot, `zoom/zoom-chatbot-claude-sample`, at https://github.com/zoom/zoom-chatbot-claude-sample, which the skill labels as its AI integration sample.

For a more basic starting point, the same list includes the Chatbot Quickstart, `zoom/chatbot-nodejs-quickstart`, at https://github.com/zoom/chatbot-nodejs-quickstart. The skill describes that repository as the official tutorial. The quickstart and the Claude chatbot are two of the five samples on that list.